**Why a delegating coordinator seems to go quiet in Claude Managed Agents**

A developer runs a multiagent session, the coordinator delegates to a long-running subagent, and none of that subagent's text shows up until it finishes. This observability gap comes from how the session-level stream works in the Claude Managed Agents beta: live previews cover only the primary thread, and subagent text is held back until the full turn is buffered. Seeing that work as it happens requires per-thread delta streaming, which uses the `event_deltas` parameter on the subagent's own thread stream.